`oauth_anthropic_creds` is an authentication type for Claude connectors, which link Claude to remote MCP servers. It is OAuth 2.0 with Anthropic-held client credentials. Claude supports it, and the developer's setup step is to enter the client in the developer portal. It works for listings with a Universal URL or Multiple URLs, but not for a listing that uses a URL pattern, where each customer enters their own server URL.